A hotel chain's review-reply service always sends the randomness setting, even when it sits at its default. Testing newer models on API version `2023-06-01` gives a puzzling result: Claude Sonnet 5.6 answers normally and Claude Opus 4.7 returns a 400 for the same request body.

Both behave as designed, because newer Claude models refuse the sampling parameters `temperature`, `top_p` and `top_k` in two different ways. Opus 4.7 and later reject any request that carries one of them, default value included. Claude Sonnet 5.6, Sonnet 5.5, Sonnet 5 and Haiku 5.5 reject only non-default values, which is why the default slipped through.

Removing the field fixes both cases, since neither group accepts a tuned value. In the `anthropic` Python SDK 1.x the keyword arguments raise `TypeError` anyway, and `extra_body` does not get past the model's refusal. API version `2026-10-21` rejects all three on every model.